An organization's Claude Code workspace on Claude Platform, created automatically by Anthropic at the first Claude Code sign-in with a Claude Console account, keeps Claude Code traffic apart from other API workloads. Usage by Claude Code is rate-limited separately. Admins can also set a cap on the share of the organization's limits that it takes, using Rate limits in the Claude Console at `platform.claude.com/spending/rate-limits`.